**Q: Is there a recorded Anthropic session on using Claude for security? I heard they did one with Tenex.**

Yes. It is called "Claude for Security Leaders: Cyber 101 Virtual Workshop with Tenex", and it is listed on claude.com as available on demand. Anthropic and its partner Tenex describe it as a 90-minute live session on two questions: what changed in security during the year, and what to do about it. The "101" in the title signals an introductory level, and the workshop does not assume that you have used Claude before.